An ecologist studying plant populations asked an AI about her analysis and got a confident conclusion with no working shown. She could not tell which assumptions it rested on, so she redid everything by hand.

Claude Academy's AI Fluency for Scientists (beta) addresses this in one of its three stated outcomes: by the end, learners can ask for answers they can check, with the code, assumptions and sources shown. The other two outcomes are getting help analyzing sensitive data without sharing the data, and handing off a whole workflow and then testing whether the result can be trusted. She would practice directly in Claude, since most of the 40 lessons are hands-on exercises there. The course is for working life scientists and needs no AI experience.